**Code review: the calculator tool in the Claude Cookbook "Tool evaluation" notebook**

Under review is the Python example tool from the notebook published September 10, 2025, which uses the Anthropic SDK. A tool here has two parts: a function that does the work, and a schema that tells Claude how to call it.

```python
def calculator(expression: str) -> str:
    """A basic calculator that performs arithmetic operations."""
    try:
        result = eval(expression, {"__builtins__": {}}, {})
        return str(result)
    except Exception as e:
        return f"Error: {str(e)}"

calculator_tool = {
    "name": "calculator",
    "description": "",  # An unhelpful tool description.
    "input_schema": {
        "type": "object",
        "properties": {
            "expression": {
                "type": "string",
                "description": "",  # An unhelpful schema description.
            }
        },
        "required": ["expression"],
    },
}
```

**Comment 1, the `eval` call.** The expression is executed with Python's builtins emptied out. That restricted `eval` exists for demonstration only. Before this code reaches production, replace it with something safer, such as a math expression parser.

**Comment 2, return values.** Both paths give back a string. A successful evaluation passes through `str(result)`, and a failure is caught and reported as text beginning with `Error:`. Nothing raised by a bad expression leaves the function.

**Comment 3, the schema shape.** The tool is named `calculator`, and its `input_schema` is an object with exactly one property. That property, `expression`, is a string and is listed as required, so it lines up with the function's single argument.

**Comment 4, the descriptions.** The tool-level `description` and the `expression` parameter's `description` are both empty strings. The code comments beside them label each one unhelpful, so this schema should not be copied as a model of a well-documented tool.